When a university press changed IT managers, the developer of its staff-directory sync expected the outgoing manager to vanish from Claude along with the other leavers. The press uses a Claude Enterprise organization on claude.ai, the sync calls the Admin API with an Enterprise Admin API key, and the outgoing manager is an organization admin.

The Admin API doesn't support removing admins of a Claude Enterprise organization. They are removed in claude.ai organization settings, at https://claude.ai/admin-settings. The sync should detect leavers who are admins, leave them out of its API removal step, and open a task with that link for someone to complete by hand.

Claude Console organizations differ: there, an admin can be removed through the Admin API with the right credential, although a few organizations get a 400 error with any credential.